# `thread.Messages()` tells you how to retry a failed send

`thread.Messages()` shows whether an Anthropic Go SDK message thread (beta) kept your message after `Send` or `SendStreaming` failed. If it is longer than before the call, the message was kept, so retry with a `Send` that has no messages; resending would repeat it. If it did not grow, make the same call again.

```go
before := len(thread.Messages())
msg, err := thread.Send(ctx, params)
if err != nil {
	if len(thread.Messages()) > before {
		msg, err = thread.Send(ctx, anthropic.BetaMessageThreadSendParams{})
	} else {
		msg, err = thread.Send(ctx, params)
	}
}
```